A weather bot for sailors must look up the forecast before answering, so its developer forces the lookup by naming the forecast function in `tool_choice`. When he tries a Claude model through his official OpenAI SDK, the request is rejected with a 400 error.

He has met a limitation of the OpenAI SDK compatibility layer, which lets OpenAI SDK code call the Claude API. On some Claude models, a `tool_choice` that forces a tool call returns a 400 error. This covers both forcing styles: the value `"required"` and a named function. Swapping the function name for `"required"` would therefore not help on an affected model.

The value to use is `"auto"`, which doesn't force a tool call. He keeps the forecast function in the request and changes `tool_choice` to `"auto"`. Because the restriction applies only to some models, the same forced request might be accepted by a different Claude model.